**Our shopping assistant leaves people staring at a spinner while it builds a product carousel. Can we fix that without switching models?**

Yes, by streaming the component as it forms. Anthropic's "A guide to the anatomy of effective commerce agents" (Ali Shazal and Matthew Koen, September 2, 2026) lists this as the first of two techniques that shorten perceived latency, the time until the screen does something, without touching the model. The authors put a typical rendered commerce response at 500–700 output tokens, which means five or more seconds of spinner when nothing streams. If your UI components are presentation tools, meaning tools the model calls to display something (such as `present_products`), send each parameter to the client as it streams and render the page progressively.